**I send two Claude requests in parallel from Java and keep whichever finishes first. If I cancel the slower one, will the SDK go on retrying it in the background?**

Not on Java 9 or later. There, canceling the `CompletableFuture` returned by an async Anthropic Java SDK call has two further effects: the HTTP request behind it is aborted, and any retries stop.

```java
CompletableFuture<Message> slower = client.async().messages().create(params);

// once the other request has won
slower.cancel(true);
```

Check your runtime version before depending on this. The SDK itself runs on Java 8 and later, but the abort and the end of retries are specified only for Java 9 and up, so a Java 8 deployment should not count on them.